`agent_toolset_20260401` is the type of the built-in toolset entry in a Claude Managed Agents (beta) `tools` array. Its `default_config` sets the default permission policy, and its `configs` list adjusts individual tools by name. Placed in the array passed to `sessions.update()`, the following Python entry makes `auto` the default policy and disables `web_fetch` and `web_search`:

```python
{
    "type": "agent_toolset_20260401",
    "default_config": {"permission_policy": {"type": "auto"}},
    "configs": [
        {"name": "web_fetch", "enabled": False},
        {"name": "web_search", "enabled": False},
    ],
}
```